Missing records of Anthropic staff views can come down to where data is stored or which workspace it belongs to. Data that sits in customer-owned storage on Claude Platform, the Claude API, is left unrecorded. So is data in any workspace where the feature is off while other workspaces have it on. Both are exclusions from Access Transparency, which covers all workspaces when Anthropic enables it for the whole organization.